Nadia and her brother each run a small staffing agency. She uses Clay and he uses Apollo, and both want to know how a prospect's work email address can reveal the size and sector of the employer.

The lead-triage skill in Anthropic's small-business plugin enriches HubSpot leads by email domain, with a path for each connector.

With Clay, it calls `find-and-enrich-company` per domain and reads industry and employee count from the returned company data points. It batches through `find-and-enrich-list-of-contacts` when the connector offers that for the whole set.

With Apollo, it calls `apollo_organizations_enrich` per domain and reads `industry` and `estimated_num_employees`.

Either path applies to leads with no associated company and a business email domain, and it runs only after the owner agrees to spend the credits for that run.